**`browser_toolset_20260801`: who hosts the browser and what it covers**

`browser_toolset_20260801` identifies the browser use tool that launched on the Claude API on August 19, 2026. It was a client toolset for driving a browser, and the browser was one that the developer's own application hosted. Its working area was the browser viewport, not a whole desktop. At launch it was available for Claude Fable 5, Claude Mythos 5, Claude Opus 5, Claude Sonnet 5, and Claude Opus 4.8.